**The Cowork progress panel**

The progress panel in Cowork, Claude's workspace for connected tools, shows in real time which connectors are being queried. Connectors link Claude to platforms such as Slack and Notion. If a daily briefing is taking longer than expected, the panel lets you see which platform is the bottleneck.